**`The list of installed plugins (installed_plugins.json) could not be read, so marketplace "<name>", which managed settings declare, cannot be taken back from another source`**

Claude Code shows this message when a file read fails just before a marketplace replacement. A marketplace is a catalog that Claude Code installs plugins from. When your organization declares one in managed settings, Claude Code reads `installed_plugins.json` before it replaces your marketplace with the declared one. The message means that this read failed, so the replacement could not go ahead.